Human agents figure in two goals for a Claude customer support chatbot. The chatbot should typically resolve 70–80 percent of inquiries successfully on its own, with the exact figure depending on inquiry complexity; that share is the deflection rate. It should also recognize the queries that need a person and pass them on appropriately. Tracking correct handoffs against handoffs that should have happened but didn't, with a goal of 95 percent accuracy or higher, gives the metric called escalation efficiency.